**`holdOnCacheImpact` (TypeScript Agent SDK)**

`holdOnCacheImpact` is an option of `reloadPlugins()` in the TypeScript Agent SDK. Set to `true`, it holds a reload that would invalidate the conversation's prompt cache instead of applying it. Claude Code runs the check that the interactive `/reload-plugins` command makes before it warns about the cache cost.

```typescript
// q is the Query object that query() returned
const result = await q.reloadPlugins({ holdOnCacheImpact: true });
```

The option requires Agent SDK v0.3.268 or later. A Claude Code executable older than v2.1.268, such as one set through `pathToClaudeCodeExecutable`, ignores it and applies the reload.